Nobody at a parking-payments company configured automated session reviews, yet the option shows up on their self-hosted Claude Managed Agents server. The developer wants it gone from one internal server and wonders whether to force it on for another.

The option is risk detection, and a server offers it by default whenever it can run it. The key `risk_detection.serve` (environment variable `CMA_RISK_DETECTION__SERVE`) controls this, and `false` turns it off:

```yaml
risk_detection:
  serve: false
```

On Docker Compose and Kubernetes, set it in the file rather than as a variable, then apply the change.

Writing `serve: true` yourself adds startup conditions. The server then doesn't start if it is set up for several tenants, if `retention_age` is under `672h`, or if the file has a `mail` section with only one of `mail.username` and the password set. Check all three before forcing it on.